**Suspect the layer in between**

Your request to `claude-opus-5-6` includes a `block_binding` setting, and the Claude API rejects it with a message ending `block_binding: Extra inputs are not permitted`. Check first whether thinking is turned off, since that produces the same message. If thinking is on, the beta header didn't arrive. A "bound to a different conversation" error that keeps asking for the header means the same thing. In both cases a proxy or library that relays your traffic might have stripped `anthropic-beta: thinking-binding-controls-2026-08-01` before it reached the API.